**Need to check a batch of copy for off-brand wording. Which skill in Brand Tone Skills - Automations.app, and what does it check against?**

Use brand-voice-consistency-review. As the plugin's listing in the Claude marketplace describes it, the skill reviews a batch of copy against material that is supplied to it: approved voice rules, terminology and claims evidence. From that comparison it identifies brand drift, meaning places where the copy has moved away from those rules, and it prioritizes concrete revisions. The listing adds that the skill keeps a transparent audit rubric. Of the 12 independent AI agent skills in Brand Tone Skills - Automations.app, this is the one named for consistency review.